Lucía, an operations engineer at a travel company, wants to compare the Claude tokens that passed through her booking app's API key with the usage that involved no API key at all. So far she has been subtracting per-key totals from the grand total.

The `api_key_ids[]` filter of the Claude API's beta endpoint `GET /v1/organizations/analytics/usage` does this directly. It matches usage authenticated by the listed keys (`apikey_...`), whichever identity the usage is attributed to. Adding an empty entry, `api_key_ids[]=`, also matches usage that no API key authenticated.

```
GET /v1/organizations/analytics/usage?starting_at=2026-03-01T00:00:00Z&api_key_ids[]=apikey_...&api_key_ids[]=&group_by[]=api_key_id
```

With `group_by[]=api_key_id`, each key gets its own values, and usage without a key appears with a null `api_key_id`. The request needs an API key with the `read:analytics` scope or an Admin API key; organizations with HIPAA readiness enabled receive a 400.